Month end takes Yusuf, a financial controller, a full day of comparing spreadsheets and writing up a report in his department's format. He asks whether anyone in his field has reported saving time by teaching Claude their procedures.

One such account appears in Anthropic's announcement of Agent Skills, which are folders of instructions, scripts, and resources that Claude loads when needed. A quoted customer said: "Skills streamline our management accounting and finance workflows. Claude processes multiple spreadsheets, catches critical anomalies, and generates reports using our procedures. What once took a day, we can now accomplish in an hour."

The day-to-an-hour figure is that customer's own report about its own workflows. To try the approach, Yusuf could package his department's reporting procedures as a custom skill.